The `_20260209` versions of web search and web fetch in the Claude API default to being called from a code execution container. On Claude models that don't support programmatic tool calling, these versions carry a requirement: the tool must declare `allowed_callers: ["direct"]`, so that Claude calls it directly. Omitting the field on such a model produces a validation error whose message says to set it.

```json
{
  "type": "web_search_20260209",
  "name": "web_search",
  "allowed_callers": ["direct"]
}
```